Look at both storage selections on the workspace before retrying a failed save. In Enterprise Frontier Safeguards (beta), your Amazon S3 bucket should still appear for **Sealed Safety Data storage** and for **Safety Case and Transcript storage**. With both confirmed, repeat the save in the Claude Console, and contact your Anthropic account team if the same error reappears. This routine answers two messages: one stating that Anthropic can't check the bucket's setup, and one stating only that workspace settings failed to update.